**Is it safe to delete the "still running" placeholder from history once the real output is there? It looks redundant.**

Not while the later output remains. With async tools on the Messages API, that placeholder is the call's first result, the `tool_result` with `status: "running"`. The API reads a call's state only from the conversation, and two rules cover what `messages` must hold:

- While the call is running, keep the call and all its results, progress updates included.
- After the call has ended, keep the call and its first result for as long as `messages` contain a later result of that call.

As long as the final output is in the history that you send, the original call and its first running result stay with it.